`cowork_live_artifacts_enabled` is an update type found in the `updates` array of a `ClaudeOrganizationSettingsUpdated` activity, which the Claude Compliance API returns from `GET /v1/compliance/activities`. It signals that the organization's "Live Artifacts in Cowork" setting was changed. That setting decides whether members may use and share the pages that Cowork saves on their computer. The entry's optional `current_value` and `previous_value` fields are each a boolean or null.